# How to use an existing Claude Tag authorization server connection in another Slack channel

Suppose your OAuth 2.0 authorization server is already connected to Claude Tag, so Claude can exchange its identity token for your access tokens, and a second team wants Claude to call the same API from its channel.

1. **Reuse the connection.** A server gets one connection. Entering the same token endpoint again on the **Federated agent access** page produces "This token endpoint is already connected in the bundle". A bundle determines where a connection is available, because Claude uses the connection in the channels where its bundle applies. Apply the existing bundle where the second team needs the server. Keep in mind that a place you add to a bundle gets everything else in that bundle too.

2. **Tell Claude what the API is for.** Add a line to the scope's custom instructions:

   ```text
   The internal orders API is at https://api.example.com; see GET /openapi.json for what it offers. Authentication is already set up.
   ```

3. **Test in the channel, not in a direct message.** Federated connections, authorization server connections included, run only in agent sessions, and a Slack channel is one. A direct message with `@Claude` is a personal session that runs under a person's own account, and these connections don't work there. Start a new thread in the channel and ask Claude for a small read.

4. **Read a 403 carefully.** When Claude reports HTTP 403 and the reason opens with `request blocked: federated connections work only in agent sessions`, the request came from a personal session. Repeat the test from a new thread in a Slack channel where the connection applies.

New threads pick up the connection on their own. In a thread that is already running, ask Claude to use the API and name its host.